**Q: I figured I could point Claude Code's sandbox at my own ripgrep and `socat` binaries from the repo's `.claude/settings.json`. Is that right?**

Keys exist for both binaries, but neither can go in the project file, nor in `.claude/settings.local.json`.

`sandbox.ripgrep` makes Claude Code use your own ripgrep binary inside the sandbox. Set it in user settings (`~/.claude/settings.json`) or in managed settings.

`sandbox.socatPath` points the sandbox proxy at a `socat` binary located outside `PATH`. This one is managed-only, meaning it has to come from the settings your organization deploys. You can therefore configure ripgrep yourself, while the `socat` path needs whoever maintains your managed settings.